**Grounding an assistant in vetted content: the Epilepsy Foundation's Sage**

The Epilepsy Foundation is a nonprofit that serves people with epilepsy across the United States, and its mission is to ensure that no one faces epilepsy alone. Its public assistant, Sage, is a Claude-powered AI epilepsy assistant. Sage is *grounded*, meaning that it answers only from the Foundation's medically reviewed content. When it has no answer, it says so rather than guessing.

David-Alexandre Jost, the Foundation's Chief Technology and Innovations Officer, explained the origin of this stance in a customer Q&A with Anthropic. The Foundation decided early on to have authoritative content from the start, he said, because frightened people searching for a cure or a treatment end up on forums and sites that no one has checked. Nothing appears on epilepsy.com until both the editorial board and the marketing team have approved it. In Jost's account, that approval step is why Sage could be grounded in the knowledge base, and the grounding is what separates Sage from opening any AI chatbot and prompting it.

Grounding reached further than the team expected. Jost reported that Sage began showing behaviors nobody had programmed, and that these turned out to be baked into the ingested content. The Foundation's lifestyle articles give real recommendations, such as how to handle a situation at school, and Sage learned on its own to offer that kind of guidance.

Jost was also making this argument outside the organization. He said the Foundation had just submitted an abstract to the American Epilepsy Society. If accepted, it would lead to a December panel on why a conversational chatbot like Sage requires empathy, and on the importance of grounding it in content you own, with a team behind it that can do the editorial process.